`input_transformations` records become a cost measurement once they are joined to eval results. On Claude API models with preserved thinking, such as Claude Mythos 5.1, editing an earlier turn invalidates the `thinking` blocks after it. Run the harness unchanged, with `drop_block` set in the eval runner so that those blocks are dropped rather than causing an error. Save `input_transformations` from every response, then link the records to each conversation's score and token usage. The joined data shows whether conversations that lost reasoning scored worse or used more tokens, and how large the difference was.